Getting an OAuth access token for an agent takes a self-hosted Claude Managed Agents server two moves under the beta WAG feature. First it signs a short-lived JWT (JSON Web Token) whose identity is the agent rather than any user. Then it exchanges that JWT at the authorization server guarding the target MCP server. The signed JWT is called a workload authorization grant.